**Q: I'm about to run `/ai-governance-legal:cold-start-interview` for the first time. Which documents should I dig up beforehand?**

Part 5 of the interview in Anthropic's ai-governance-legal plugin, called "Seed documents" and allotted 3-4 minutes, asks which of five kinds of document exist and invites you to share what you can:

1. Your AI or acceptable use policy, internal or public-facing.
2. A prior AI impact assessment or AI risk assessment, even a rough one.
3. Key vendor AI agreements or AI addenda.
4. A model inventory or AI system register, even a spreadsheet listing what AI you run and where.
5. An allowlist or blocklist: approved tools, prohibited tools, or a tiered approved vendor list.

The interview says that having none of them is fine and not unusual.